A museum curator using Claude in PowerPoint scores a weak answer and types three sentences explaining what went wrong. Earlier, he typed "curator" as his job because the list did not offer it. He is curious where those words end up.

In Claude for M365, rating a response and adding a comment is available with a Claude account sign-in. Usage events go to Anthropic's server at `pivot.claude.ai`, which forwards them to Anthropic's event logging service. His comment does reach that server, but the server forwards only the comment's length, not its text.

The job role is handled in a similar way. When a user types a role that is not on the list, the server forwards that the user chose Other, but not the text he typed.